When your builds run on a hosted CI service, the issuer signing your identity tokens also signs tokens for that service's other customers. Trusting the issuer alone would let any of them through to your Claude API access. The remedy sits in the Workload Identity Federation rule: each rule on a shared issuer identifies your organization, project, or repository there. On some shared issuers, GitHub Actions and GitLab.com among them, the API refuses a rule that lacks this. Elsewhere, don't count on a rejection.